Hoping to watch traffic from a real-estate listing writer, a developer points `ANTHROPIC_BASE_URL` at a small logging proxy. Nothing shows up there. The agents run on a self-hosted Claude Managed Agents server with `inference.provider` set to `vertex`, and they keep working as before.

This is expected. Whenever `inference.provider`, the setting that chooses where model calls go, holds any value other than `anthropic`, the server disregards three environment variables: `ANTHROPIC_BASE_URL`, `ANTHROPIC_API_KEY`, and `ANTHROPIC_AUTH_TOKEN`. Such a server has no use for a Claude API key either. Under `vertex` it authenticates with Google Application Default Credentials instead.

One case is different. If the provider is a model gateway that you run, and you tell the server to read the gateway's key from one of those variables, the server does read that variable.